The risk-assessment skill in Anthropic's Operations plugin ends with its output instruction for Claude: "Produce a prioritized risk register with specific, actionable mitigations. Focus on risks that are controllable and material." A risk register is a record of each risk with fields such as likelihood, impact, mitigation and owner, and a mitigation is what is being done to reduce a risk's likelihood or impact.